Nobody on a biotech company's data team remembers choosing which model answers them in Slack, and their engineering manager wants to know how it gets picked.

In Claude Tag, the `model` setting names the model Claude uses. It is a string that takes either a model identifier or the name of a model line. Settings can be stored at several levels, such as the organization's Slack defaults or a workspace, and the nearest level that sets `model` decides. When no level sets it, Claude uses the product's default model.

He can inspect this with the Anthropic Terraform provider (public beta):

```hcl
data "anthropic_beta_claude_tag_slack_workspaces" "models" {
  include_inherited = true
}
```

Each item's `settings` then holds what applies in that workspace, and the `model` member of `sources` names the level the value comes from.